**What `Bash(git log * main)` matches**

`Bash(git log * main)` is a Claude Code Bash permission rule with a wildcard in the middle. The words `git log` are fixed at the front, `main` is fixed at the end, and the `*` covers any text between them. The shorter command `git log main` is not matched, and neither is a command with another subcommand.

```
matches:        git log --oneline main
matches:        git log -5 main
matches:        git log --output=<file> main
doesn't match:  git log main
doesn't match:  git push origin main
```